**Allow Auto mode (`autoModeEnabled`) and unreviewed models**

**Allow Auto mode** (`autoModeEnabled`) is the setting that a Claude Desktop on 3P administrator turns off when the model provider doesn't review actions for a model that users need. The condition is judged by the time Claude Code's built-in safety check ends, on February 16, 2027, at 10 AM Pacific Time (18:00 UTC). Until then, the built-in check reviews Auto mode actions that the provider doesn't.